# Cutover checklist for Claude Fable 5.2

Work through these questions before sending production traffic to `claude-fable-5-2`. The retention and thinking items hold for Claude Mythos 5.2 as well.

**Does the organization or workspace have 30-day data retention?** Both 5.2 models are designated Covered Models and need it, like Claude Fable 5.1 and Claude Mythos 5.1. Without it, Claude API requests fail.

**Is a legacy zero data retention (Legacy ZDR) arrangement in place?** If so, the models are unavailable unless Anthropic has expressly authorized their use. Talk to your Anthropic account team, or set retention workspace by workspace.

**Do any Claude Managed Agents agents have an advisor?** Its `model` is a second name to change. An agent executing on Claude Fable 5.2 needs `claude-fable-5-2` or `claude-mythos-5-2` as its advisor.

**Does the rollback plan move live conversations between models?** Returning a conversation to Claude Fable 5.1 drops its reasoning, and no error signals the loss. Some other switches do the same, so check each one to or from a 5.2 model beforehand.

**Can a conversation be resumed from another account?** Thinking blocks, which hold the model's reasoning, are usable only by the account that produced them or an account linked to it. Blocks sent by any other account are dropped before reaching the model, while the request still succeeds.

**Will you be able to see those drops?** The beta header `thinking-binding-controls-2026-08-01` reports them on the Claude API and Claude Models on Google Cloud (Google managed). With it, look in the response's `input_transformations` for entries carrying `reason: "organization_binding_mismatch"`, which identify the dropped blocks.